Why would a team still inspect the certificates on its Claude Enterprise MCP tunnel after shutting off a leaked credential? During the exposure, someone may have added or revoked a certificate authority (CA), and an added CA survives the revoke. The credential that allows those CA changes is the setup token, and its holder keeps that power until an Owner revokes it. The certificate check that follows is how a leftover, unrecognized CA gets found.